**Q: The button I need is somewhere below the visible area. Which browser tool in Anthropic's beta Messages API brings a specific element onto the screen?**

Use `scroll_to`, which scrolls an element into view. Its `target` is an element reference (`BetaBrowserRefTarget`), the kind of identifier a prior `read_page` or `find` result hands back. It also takes an optional `tab_id`, and the active tab is used when you omit it. This differs from the separate `scroll` tool, which scrolls at a viewport position and requires a coordinate target. Keep in mind that references go stale after navigation or a major re-render. An `input` for `scroll_to`:

```json
{ "target": { "type": "ref", "ref": "ref_7" } }
```